An engineer at a small agency looks after four projects, each kept differently. One lives in a GitHub repository, one exists only in a folder on his laptop, one has been packaged as a container image, and the fourth has not been started yet. He would like one place that accepts all of them and serves them over encrypted connections.

Railway, a cloud provider listed in the Claude Marketplace, says it can deploy from each of these starting points. According to Railway, a project can ship from GitHub, from a local directory, from a Docker image or from a one-click template, which suits the project that has no code so far. Deployments come with automatic TLS, the protocol that encrypts traffic between a site and its visitors, so he would not have to set that encryption up by hand.